`file:` in `$client->files->upload()` treats a plain string as the contents of the file. The Anthropic PHP SDK (0.43.0 or later, no beta header) does not interpret that string as a path and does not open anything on disk. In the call below, the Claude Files API receives the text `upload_me.txt` itself, not the data stored in a file of that name.

```php
$client->files->upload(file: 'upload_me.txt');
```

A file on disk is uploaded by importing `Anthropic\Core\FileParam` and passing `FileParam::fromResource(fopen('upload_me.txt', 'r'), contentType: 'text/plain')` instead.